Both legacy reporting APIs for Claude are tied to a single product. The Usage and Cost API serves Claude Console (Claude Platform) organizations, takes an Admin API key or another Admin API credential, and is not available to Claude Enterprise. The Claude Enterprise Analytics API's cost and usage endpoints serve Claude Enterprise (claude.ai) organizations, take an Analytics API key, and are not available to Claude Console organizations.